To find out roughly how much a Claude organization spent on automated pull request fixes during the past 30 days, go to claude.ai/analytics/pr-steward, which shows the estimated total for Claude Code's PR Steward. When the question is what one repository cost, go instead to **Organization settings > Claude Ship** and click **Edit** beside that repository. The dialog that opens shows the repository's estimated PR Steward spend.